During intermission, a theater's stage-management agent on Claude Opus 5.5 should get a short note for its next reply and also lose its lighting-control tool. The developer packed both into one temporary message and received a 400 error.

That temporary message is a turn-scoped system message (`role: "system"` with `clear_at: "next_user_message"`, in beta under `mid-conversation-system-clear-at-2026-08-21`). Its `content` is restricted to text, either a string or one or more `text` blocks. A `tool_addition` block, a `tool_removal` block or an `output_config` field on it is refused with a 400.

Splitting the message solves it. The note stays turn-scoped and text-only:

```json
{
  "role": "system",
  "clear_at": "next_user_message",
  "content": "Intermission has started. List the cues for act two."
}
```

The `tool_removal` block travels in its own `role: "system"` message with `clear_at` left off, and any `output_config` would go in such a message too. Mid-conversation tool changes are also in beta.